# Letter to a new teammate inheriting a TypeScript Converse app

Dear Ngozi,

You are taking over the support-chat backend just as it moves from Amazon Bedrock to Claude Platform on AWS. Bedrock's stack is run by AWS, while the new platform is run by Anthropic and reached through our AWS account. Four things surprised me, so I am writing them down.

The biggest job is the message layer. The app speaks the Bedrock Converse API on `bedrock-runtime`, and both its requests and its responses must be reshaped to the Messages API format. InvokeModel code would need the same rewrite. The live typing effect needs attention too: Bedrock sends us AWS EventStream, and the new platform sends SSE (server-sent events), the format the Claude API uses.

The dependency swap is smaller. In TypeScript, `@anthropic-ai/bedrock-sdk` gives way to `@anthropic-ai/aws-sdk`. Other teams will ask about theirs: Python goes from `anthropic[bedrock]` to `anthropic[aws]`, C# from `Anthropic.Bedrock` to `Anthropic.Aws`, Java from `com.anthropic:anthropic-java-bedrock` to `com.anthropic:anthropic-java-aws`, and Rust from `anthropic --features bedrock` to `anthropic --features aws`. PHP's `anthropic-ai/sdk` and Ruby's `anthropic` are named identically on both platforms.

Our staging environment authenticates with an Amazon Bedrock API key. The migration calls for a new Claude Platform on AWS API key, together with IAM permissions to use it.

Finally, signing up provisions a fresh Anthropic organization, something Bedrock never asked for, and an existing organization can't be converted. The platform is offered in every AWS commercial region, whereas Bedrock follows its own regions list.

Good luck,
Marek